**Q: How will I know `/start` finished? I believe the productivity plugin prints some kind of summary with counts.**

A: It does. The last step of the `start` skill in Anthropic's productivity plugin has Claude report the results of setup. The report gives the number of items in `TASKS.md` (the task list), gives the counts of people, terms and projects in memory, and says the dashboard can be opened in the browser. The template, where each X stands for a count, looks like this:

```
Productivity system ready:
- Tasks: TASKS.md (X items)
- Memory: X people, X terms, X projects
- Dashboard: open in browser

Use /productivity:update to keep things current (add --comprehensive for a deep scan).
```